When several prototypes of a major feature can be built within hours, detailed architectural review matters less as a gate. In the earlier model, coding was long and costly, so finding a security issue before it began could spare months of re-development. Jason Clinton, Anthropic's Deputy CISO, made this argument on July 21, 2026 to explain how the role of the project security review (PSR) has shifted in an AI-native software development lifecycle.